A release engineer has a script that calls GitHub with a token read from an environment variable. She wants it to run in Claude Code cloud sessions, using an environment that several teammates share.

She can set `GH_TOKEN` or `GITHUB_TOKEN` in the cloud environment's settings. The token passes through to the container unchanged, so her script and GitHub's `gh` CLI use it directly.

The cost is exposure. A token set this way is an ordinary environment variable, and anyone who uses the environment can read it. The alternative is to leave both variables unset and let the GitHub proxy authenticate, which keeps the credential out of the environment configuration and the session VM. On that path, a script reading `GITHUB_TOKEN` directly receives only a placeholder.

Cloud sessions need a Pro, Max, Ultra, or Team plan, or an Enterprise seat including Claude Code.